When Claude Code looks for a plugin and finds no usable copy, for example after the user has cleared the plugin cache, it records the problem in the **Errors** tab of `/plugin`. The entry names both the plugin and a location, in the form `Plugin "<name>" not cached at <path>`. Version matters when reading it: prior to v2.1.323, Claude Code could also print that line for a plugin the user hadn't installed and that nothing but a repository's settings turned on.